Successful responses don't prove that a Claude Platform workspace can still use its encryption key. Requests can continue to work for as much as an hour after the workspace loses use of the key, and they fail after that. The delay appears when the key management service is unreachable, and also when the key is revoked or disabled, provided it had already taken effect. The key in question is the customer-managed key (CMEK), accessed through Enterprise Data Controls or Enterprise Frontier Safeguards, a beta offering.